**Q: Looking at Anthropic's Admin API response for a single API key, aren't `created_by` and `principal` the same thing? I was going to parse both with one function.**

Their shapes differ, so code that expects identical keys will break. This excerpt comes from the example response of the Admin API's Retrieve API Key endpoint (`GET /v1/organizations/api_keys/{api_key_id}`, Admin API key required):

```json
"created_by": {
  "id": "user_01WxYzAbCdEfGhJkMnPqRsTu",
  "type": "user"
},
"principal": {
  "type": "user_actor",
  "user_id": "user_01WxYzAbCdEfGhJkMnPqRsTu"
}
```

`created_by` identifies who created the key, using an `id` and a `type` of `"user"`. `principal` is an object whose `type` is `"user_actor"`, and it stores the user's ID under `user_id` rather than `id`. Both objects point to the same user in this example, which makes them look interchangeable, but the field names and `type` values are distinct.